Rewriting one paragraph in a formatted Word document without disturbing nearby numbering or styles is a matter of selecting the passage and giving an instruction such as "Tighten this paragraph and drop the passive voice." Completing a template with new drafting that picks up the document's heading and paragraph styles is a related need. Both are handled by Claude for Word, the Word add-in available to Pro, Max, Team, and Enterprise plans.